A school district's technology coach has only two hours of staff time for Claude training. Her draft plan spends most of it drilling teachers on how to give examples and ask for a particular tone, and she worries it is still too little.

Anthropic's AI Fluency Index suggests she can lighten that part. These are Description skills, the skills of shaping what Claude gives you. They appear to grow organically and non-linearly with time and exposure to Claude. Users who have been around longer provide examples more often, set interaction style more deliberately and communicate tone expectations more clearly.

People who keep using Claude tend to find these skills on their own. With limited training time, simply exposing teachers to different types of Description that they can practice with Claude should prove fruitful, so a brief tour of the options can replace the long drill.